Claude Mythos 5.1 is an Anthropic model for Project Glasswing participants. It shipped alongside Claude Fable 5.1, and the two were announced in the same claude.com changelog entry. Mythos 5.1 shares its listed specifications with Fable 5.1: a 1M token context window by default, 128K max output tokens, and always-on adaptive thinking.